**Troubleshooting checklist: Archive Session for Managed Agents on Amazon Bedrock**

When a call to archive a Claude Managed Agents session on Amazon Bedrock does not behave as expected, compare it with the definition of this beta endpoint, one item at a time.

**Is the method and path right?** The operation is `POST /anthropic/v1/sessions/{session_id}/archive`. Check that the path begins with `/anthropic/v1`, that it ends with `/archive`, and that the method is POST.

**Is the ID a session ID?** The path has a single parameter, the string `session_id`, which is the unique identifier of the session being archived. A typical value is `sesn_011CZkZAtmR3yMPDzynEDxu7`. The example response also contains IDs that begin with `agent_` and `sesrsc_`, and those belong to the agent and to a resource.

**Do the headers match?** Neither `anthropic-version` nor `anthropic-beta` is required. The first takes a string and the second takes an array of AnthropicBeta values. For comparison, the reference request sends:

```
anthropic-version: 2026-10-21
anthropic-beta: managed-agents-2026-04-01
```

**Is the parser looking at the right level?** In the example 200 response, the top-level keys are `id`, `agent`, `archived_at`, `budget`, `created_at`, `created_by`, `environment_id`, `metadata`, `outcome_evaluations`, `resource_arn`, `resources`, `stats`, `status`, `title`, `type`, `updated_at`, `usage`, `working_directory` and `execution_identity`. A key that is absent from this list, such as `model`, sits deeper, in this case under `agent`. The example also has null values for `archived_at`, `budget` and `resource_arn`, so parsing code should tolerate null there.